Frequency, time per occurrence, degree of standardization and the cost of imperfect work are the four details to record about a repetitive task before sorting it for AI automation. For generating invoices, that means noting whether it happens daily, weekly or monthly, how long each round takes, whether cases differ significantly, and what follows from an imperfect result. Claude Academy's AI Fluency for Small Businesses course collects these notes in "Audit your repetitive tasks", Part I of the exercise "Mapping automation opportunities".